**Q: We run our Claude agent on several machines. Can a conversation that starts on one host be continued on a different one? We use the TypeScript Agent SDK.**

Yes. Set the `sessionStore` option, which takes a `SessionStore` and mirrors session transcripts to an external backend so that another host can resume them. It is `undefined` unless you supply one.

A companion option, `sessionStoreFlush`, chooses the flush mode for that store. It accepts `'batched'`, the default, or `'eager'`. Keep two conditions in mind: `sessionStoreFlush` is an alpha option, and it is ignored when `sessionStore` isn't set.

```typescript
import { query } from "@anthropic-ai/claude-agent-sdk";

const result = query({
  prompt: "Analyze this code",
  options: {
    sessionStore: myStore, // your SessionStore
    sessionStoreFlush: "eager",
  },
});
```